**I'm hesitant to schedule a Monday metrics post with Claude Tag. Once our campaign wraps up, are we stuck with it showing up in Slack forever? And what if I lose track of what we set up?**

Neither is a problem. Work that you schedule with Claude Tag can be listed later, so you can see what is set to run, and it can be canceled, so the weekly campaign metrics digest can stop when the team no longer needs it. Setting up the digest takes one message to @Claude that names the day, time and timezone, plus a data warehouse connection in the channel, and it isn't a permanent commitment.